`ClientOptions.builder().httpClient()` is where the Anthropic Java SDK accepts a replacement HTTP client, the component that sends requests and receives responses. The setting applies when you create the client. TypeScript names the equivalent setting `fetch`, and Python names it `http_client`, as in this line, where `my_http_client` stands for an HTTP client you have already built:

```python
client = Anthropic(http_client=my_http_client)
```

Registered middleware still runs its "before" code ahead of the replacement client.